The CI check for a campground reservation assistant verifies one thing before release: that the tool count is under the cap. With 90 tools marked `strict: true` it passes easily, yet production requests come back with status 400 and this message:

```
Schema is too complex for compilation.
```

The check covers only half of the rules for structured outputs on the Claude API. Besides the explicit maximum of 256 strict tools per request, internal limits apply to the size of the compiled schemas, and a request can exceed them while meeting the explicit one. The error refers to the combined complexity of the schemas in the request, so the cause may be the whole set together.

The remedy is to reduce schema complexity. Optional parameters, union types, nested objects and the number of tools all affect compiled size. Claude 5.5 and earlier models differ in some limits.